**Q: Is there an API call for changing how Claude Tag is configured in one particular Slack channel?**

Yes. The Claude API has a beta endpoint named Update Slack Channel, which you call as `POST /v1/organizations/claude_tag/slack_channels/{id}`. Its job is to change the Claude Tag settings stored on a single Slack channel, the one named by `{id}` in the path. That ID is the channel's identifier and starts with `slch_`.

Put the changes in a `settings` object in the JSON body. The method is POST even though the update is partial, so anything you leave out of `settings` keeps its current value. One exception to plan for: a Slack group direct message takes no settings, and updating one returns HTTP 400.